Hours derived from a model nobody has confirmed are, in the words of the claude-for-manufacturing geometry estimate contract, "a guess with a decimal point." Confirmation belongs to a person: the estimator rules on the estimate at Gate 3, before `quote-build` turns it into hours, and nobody else changes its approval state. The skill that generated the part model cannot sign off on its own work. In this Anthropic plugin, every geometry estimate leaves the skill with `approval.status` set to `draft`.